Luca, a backend developer at a robotics startup, hosts the sandbox for his Claude sessions himself. He sees calls for fetching jobs, confirming them and reporting that a machine is alive, and he wonders whether he must code that loop.

He does not. The Claude API beta reference lists three such endpoints, Poll for Work, Acknowledge Work and Record Heartbeat:

```
GET  /v1/environments/{environment_id}/work/poll
POST /v1/environments/{environment_id}/work/{work_id}/ack
POST /v1/environments/{environment_id}/work/{work_id}/heartbeat
```

All three are called automatically by the pre-built environment worker provided in the SDKs and CLI, which uses them to orchestrate sessions with self-hosted sandbox environments. They are documented as a reference only, and developers do not need to invoke them directly. Luca runs the pre-built environment worker from an SDK or the CLI and lets it make the poll, acknowledge and heartbeat calls.